**Q: So connecting Claude to SS&C Black Diamond is meant to cut prep time without taking the advisor out of the driver's seat. Have I got that right?**

A: You have, going by the partner statement on Anthropic's Claude for Financial Advisors page. It says that connecting Claude with SS&C Black Diamond Wealth Solutions allows advisors to bring client and portfolio information into their workflows, which reduces preparation time while ensuring that the advisors remain in control. The same statement gives the reasoning behind the connection: "AI is most effective for advisors when it works with the data and systems they already use."